A tool that writes a product title into a short database column may receive a longer title than its schema allows, even with `strict: true` set on the tool. Strict tool use on the Claude API guarantees schema validation on tool names and inputs, but string lengths and some nonstandard keywords fall outside what the API enforces. JSON responses requested with `output_config.format` have the same exception. A length check in the developer's own code covers these unenforced values.